**Q: A colleague told me that in the commerce-agents merchant demo, typing an approval in chat doesn't apply a change by default, and you have to click a button. True?**

Your colleague is correct. In the examples of Anthropic's anthropics/commerce-agents repository, every write by the merchant agent (the back-office agent for a business's staff) is staged until a person approves it. The variable `MERCHANT_REQUIRE_HOST_APPROVAL` decides what counts as approval.

Its default is `1`, which requires the button on the change's preview card. Setting it to `0` lets an approval typed in chat apply the change:

```bash
MERCHANT_REQUIRE_HOST_APPROVAL=0
```

The variable is read in `demo_common/host.py`, the host code shared by the four example APIs, and the API reads it at startup.